An agent asked to analyze a CSV needs to be told where the file is. In the Claude Cookbook's Slack data analyst bot, written in Python for Claude Managed Agents, the user's question gets an extra line, "The data is mounted at {mount}.", with `{mount}` filled in as `/mnt/session/uploads/data.csv`. The data sits at that path because the session is given a file resource that pairs the Files API upload's ID with a `mount_path`:

```python
{"type": "file", "file_id": uploaded.id, "mount_path": "/mnt/session/uploads/data.csv"}
```